**Q: This seems backwards to me. Why would I start listening to a Claude Managed Agents session in `ant` when I haven't asked the agent anything yet?**

Because `ant beta:sessions:events stream` has no catch-up. It delivers only the events emitted after the stream opens. If you send the kickoff (your first `user.message`) and open the stream afterwards, whatever the session emitted in between never reaches that stream. The pattern is called stream-before-send:

```sh
exec {stream}< <(ant beta:sessions:events stream --session-id "$SID" --format jsonl)
sleep 1
ant beta:sessions:events send --session-id "$SID" \
  --event '{type: user.message, content: [{type: text, text: "Summarize X"}]}'
```

The first command opens the stream and keeps it on a file descriptor. The `sleep 1` gives it a moment to connect, since sending too soon can still lose an event. Only then does the kickoff go out, and you read the events from `$stream`.